# Craft.io in the Claude Marketplace

Craft.io is a product management platform with a listing in the Claude marketplace at claude.com/marketplace/plugins/craft-io. The integration connects Claude directly to a user's Craft.io data for managing the end-to-end product lifecycle. The listing names five parts of that lifecycle: the backlog, PRDs (product requirements documents), customer feedback, roadmaps and strategic OKRs (objectives and key results).

The central idea in the listing is context. Craft.io, by its description, gives Claude persistent, structured context about a product, drawn from three kinds of record: work items, customer feedback and strategic OKRs. The stated purpose is for Claude to reason about the product "from high-level strategy down to granular execution, across every conversation." That wording covers two dimensions. One is range, running from strategy at the top to individual pieces of execution at the bottom. The other is continuity, since the context is described as persistent and as applying in every conversation.

The connection is made through the Craft.io MCP server, where MCP stands for Model Context Protocol. The listing says that with this server Claude works with full awareness of the product context and can do three things:

1. Query and manage backlog items.
2. Draft PRDs that are grounded in real customer evidence.
3. Prioritize work across workspaces and portfolios.

All three, according to the listing, happen without the user leaving their AI workflow.